**Missing request counts in a Claude cost breakdown**

If every row of a cost report shows `null` where a request count was expected, check the grouping. Splitting spend by cost type or by token type leaves `cost.requests` empty throughout the response. The triggers are `group_by[]=cost_type` and `group_by[]=token_type` on `GET /v1/organizations/analytics/cost`, an endpoint of the Usage and Cost Analytics API, which Claude Platform offers in beta.